Approval of a data processing activity stays with a person when Claude helps draft a Privacy Impact Assessment (PIA) through Anthropic's `claude-for-legal` repository. A human signs the PIA, and the skill that generated the document has no role in approving the processing described in it. That skill is `pia-generation` in the `privacy-legal` plugin, which lists approval among the things it does not do.